Amara builds booking software for a yoga studio. Her check on incoming Zoom notifications keeps rejecting messages, even though she has confirmed that her secret is correct. Her server parses each body into an object and turns it back into text before hashing.

That round trip is a likely place to look. The Zoom plugin's webhook verification reference, in the anthropics/knowledge-work-plugins repository, recommends using the raw body bytes captured by the web framework when checking a Zoom webhook signature, to avoid JSON re-serialization mismatches. Re-serialization means converting parsed JSON back into a string, which may differ from the bytes that arrived.

The plugin's example prefers the raw bytes and keeps a fallback:

```javascript
const body = req.rawBody ? req.rawBody.toString('utf8') : JSON.stringify(req.body);
```

When `req.rawBody` is available, it is decoded as UTF-8. Otherwise the code uses `JSON.stringify(req.body)`.